Ferry terminal kiosks get a rush of timetable questions before each sailing and then sit idle until the next boat, roughly half an hour later. The Ruby backend already caches the long timetable in its Claude API system prompt. Wanting the entry to last across the gap, the developer guesses at a different `type` value for the marker.

The `type` does not change. In the Anthropic Ruby SDK, the prompt cache marker is `cache_control: { type: "ephemeral" }`. The form with a 1-hour TTL (time to live) keeps `"ephemeral"` and adds a `ttl` key set to `"1h"`:

```ruby
system_: [
  { type: "text", text: timetable,
    cache_control: { type: "ephemeral", ttl: "1h" } }
]
```

The marker sits on the last block of the `system_:` array. To confirm reuse after a quiet spell, the developer reads `message.usage.cache_read_input_tokens` on the first question of the next rush.